A platform engineer named Tunde passes hooks to his agent and wants confirmation at startup that they were registered. So far he has been triggering a throwaway action just to watch whether a hook fires.

The TypeScript Agent SDK answers the question directly. On Agent SDK v0.3.238 or later, the object returned by `initializationResult()`, of type `SDKControlInitializeResponse`, has an optional boolean called `hooks_applied`. It reports whether Claude Code registered the `hooks` that the `initialize` request carried. The SDK sends that request once when the session starts and again on every `reinitialize()` call.

```typescript
// q is the Query returned by query()
const init = await q.initializationResult();
console.log(init.hooks_applied);
```

Tunde should not read an absent value as a failure. Claude Code omits `hooks_applied` when the request carried no hooks at all.